**`CLAUDE_CODE_SKIP_ANTHROPIC_AWS_AUTH`**

`CLAUDE_CODE_SKIP_ANTHROPIC_AWS_AUTH=1` makes Claude Code send unsigned requests when it uses Claude Platform on AWS, the Anthropic-operated Claude API with AWS authentication. It is meant for a gateway that signs requests itself: the gateway adds the SigV4 headers, AWS's request signature, and then forwards to AWS. A token that the gateway itself requires belongs in `ANTHROPIC_AUTH_TOKEN`.

```bash
export CLAUDE_CODE_USE_ANTHROPIC_AWS=1
export CLAUDE_CODE_SKIP_ANTHROPIC_AWS_AUTH=1
export ANTHROPIC_AWS_WORKSPACE_ID=wrkspc_01ABCDEFGHIJKLMN
export ANTHROPIC_AWS_BASE_URL=https://anthropic-proxy.example.com
```